Slack defaults, the organization-wide values set in claude.ai, can be the only settings that Claude uses in a channel shared across Slack Enterprise Grid workspaces. This might happen whatever the Claude Tag API returns for that channel. A read with `include_inherited` set to `true` could show a model set on the channel, for example, while Claude works from the defaults alone. The Claude Tag API is in beta and restricted to Claude Enterprise organizations.